**Faster helpers still count toward the total**

Say a Claude API task hands work to subagents and its owner wants shorter waits. Trying other models and effort levels for those subagents is part of the experiment, on an axis of their own, explored the way the main model's options are. None of this splits the spending ceiling into a main-model part and a subagent part. A measured latency search applies one figure to the complete configuration: the cost limit per task.